**Q: How do I turn on Claude Academy in the Claude desktop app? I'm on my company's Team plan.**

The steps are the same for Claude on the web and desktop:

1. Open Customize → Connectors and choose Discover.
2. Find Claude Academy and click Connect. There is nothing to sign in to, and it's ready immediately.
3. In a chat, open the tools menu and make sure Claude Academy is enabled.

On Team and Enterprise plans, an organization owner or admin may need to enable the connector for the organization first, so check with them if you can't connect. After that, Claude can search and read content from Academy, Anthropic's free learning site.